The general skill runbook in the Zoom plugin for Claude, from Anthropic's knowledge-work-plugins repository, has a step called "Confirm Event/State Handling". It says to keep use-case assumptions explicit when multiple Zoom products are combined. It also says to store cross-system identifiers, namely meeting, session, call and engagement IDs, and gives traceability as the reason for storing them.